`state.enabled`, in the Anthropic Terraform provider's `anthropic_telemetry_destination` data source, has no fields listed in the schema. The same holds for the four reasons a destination can be disabled: `state.disabled.reason.caller`, `state.disabled.reason.invalid_address`, `state.disabled.reason.redirect` and `state.disabled.reason.sustained_failure`. All five sit under `state`, the read-only attribute that says whether the destination receives deliveries.